# Short-Answer Quiz with Key: The Two Sources of Agent Skills

These questions cover Agent Skills on the Claude API and how a Messages API request identifies them.

## Questions

1. What is inside an Agent Skill, and where can a developer get one?
2. An entry reads `{"type": "custom", "skill_id": "docx"}`. Why do the two fields disagree?
3. A colleague proposes separate request builders for pre-built and uploaded Skills. Is the split necessary?
4. Which API handles uploading a Skill and managing it afterward?
5. How do you list only the Skills from one source?

## Key

1. It is an organized folder holding instructions, scripts, and resources that extend Claude's capabilities. A developer either uses a Skill that Anthropic pre-built or uploads a custom one.
2. The `type` value declares the origin: `custom` means developer-uploaded, and `anthropic` means built and maintained by Anthropic. `docx` is one of Anthropic's short names, alongside `pptx`, `xlsx`, and `pdf`, so it pairs with `anthropic`. An entry of type `custom` takes a generated ID such as `skill_01AbCdEfGhIjKlMnOpQrStUv`.
3. No. Both kinds are specified through the same `container` structure, both depend on the code execution tool, and both run in the same execution environment, so one builder serves them. Their differences are confined to provenance and management.
4. The Skills API. Its reference documents CRUD operations (create, read, update, delete) for Skills, with a separate reference for managing Skill versions.
5. Call the List Skills endpoint with the `source` parameter, which filters the results. The endpoint otherwise covers Anthropic and custom Skills together.